**Auto-merging eighty upgrades on one word**

A platform team has an agent upgrade a logging library across eighty repositories. Their pipeline merges everything when the job reports success. Last week several repositories had never been touched, and the pipeline still went green.

The pipeline read too much into this `result` from Claude Managed Agents (beta):

```json
{"type": "completed"}
```

On `workflow_run.status_ended`, it means the workflow, the program the agent wrote to run many agents, finished running. It doesn't say whether the work passed. A workflow run can end `completed` even though work on its threads failed or a thread couldn't be created.

To find failed work, read the events of each of the run's threads, which are those whose `session.thread_created` event had the run's `workflow_run_id`. Also tell the session's agent to report what failed, and gate the merge on those findings.